Compelling the model to call a tool is a pattern that has to be removed when Claude API code written for Claude Opus 5 or Claude Sonnet 5 moves to the next release in its line. Claude Opus 5.5 and Claude Sonnet 5.5 both respond with a 400 error. The parameter to look for is `tool_choice` in its forced forms, `any` and `tool`.